**Letting Claude read and act on your email**

Someone who wants Claude to find a message, answer a question about their inbox, or handle email for them needs more than read access. Claude can write a draft, send it, reply, forward, apply a label, send a message to Trash, or flag it as spam once it's linked to a Google account through the Gmail connector. One caution applies before starting: under certain settings, including the permission mode called **Auto**, sending and changing email can happen with no approval request.